An internal HTTP wrapper at a bike-share company stamps a version header onto every outgoing Claude call. Now the rider-feedback summarizer is being pointed at Google Cloud, and the maintainer asks whether that header carries over.

For a cURL or other hand-built request to Claude Models on Google Cloud (Google managed), the version travels in the JSON body as `anthropic_version`, not as a header. Two values are accepted: `vertex-2023-10-16`, or API version `2026-10-21`.

```json
{
  "anthropic_version": "2026-10-21",
  "max_tokens": 1024,
  "messages": [{"role": "user", "content": "Summarize today's rider comments."}]
}
```

The body has no `model` field because the Agent Platform endpoint URL names the model. Replacing the wrapper with the Anthropic SDK removes the step entirely: the SDK fills in `anthropic_version` on its own, using the same API version that it uses with the Claude API.